Converting a synchronous Claude API streaming loop to async leaves the request arguments untouched. In the Anthropic Python SDK, `model`, `max_tokens` and `messages` carry over as written, and only two lines are edited. The opening line switches to an async client (called `async_client` below) and to `async with`, and the text loop becomes `async for`.

```python
messages = [{"role": "user", "content": "Write a limerick"}]

# synchronous
with client.messages.stream(
    model="claude-opus-5-6", max_tokens=64000, messages=messages
) as stream:
    for text in stream.text_stream:
        print(text, end="", flush=True)

# asynchronous
async with async_client.messages.stream(
    model="claude-opus-5-6", max_tokens=64000, messages=messages
) as stream:
    async for text in stream.text_stream:
        print(text, end="", flush=True)
```